Every time the agent of an e-scooter rental fleet requests a remote lock, the backend locks the scooter immediately. The team now wants some of those requests screened and plans to flip a setting on the tool this afternoon.

The backend has to change first. In Claude Managed Agents (beta), the lock function is a custom tool that the application runs itself, so a permission policy protects nothing unless the application acts on each call's outcome. Otherwise it can run denied calls or calls still waiting for approval. Check `evaluated_permission`: run on `allow`, skip on `deny`, and on `ask` run only after approving.

Update to the latest SDK version before setting the policy too, because older tool runners and environment workers can run denied calls. Those in Python SDK 2.16.0, TypeScript SDK 1.16.0, Go SDK 2.17.0 and later handle this logic, though the application still sends the confirmation for an `ask` call.